# Request and Callback in a Zoom RTMS Bot

Starting Zoom's Real-Time Media Streams (RTMS) programmatically involves two separate HTTP exchanges, as laid out in the RTMS bot example from the partner-built Zoom plugin for Claude. The bot may send a request to Zoom, and Zoom later sends a webhook to the bot.

The outbound request is optional. It is `POST https://api.zoom.us/v2/meetings/{meetingId}/rtms`, sent with a Bearer access token, the header `Content-Type: application/json` and the body `{"type": "meeting"}`. The example shows this reply:

```json
{
  "rtms_id": "abc123def456",
  "status": "starting"
}
```

The bot then waits for the `meeting.rtms_started` event. The helper `waitForRTMSWebhook(meetingUuid)` wraps that wait in a Promise, which rejects once the configured `webhook_wait_timeout_ms` has elapsed. Its error suggests that the meeting hasn't started, that RTMS isn't enabled for the meeting, or that the webhook endpoint is unreachable.

The inbound exchange is served by an Express handler on `/webhook`, and its order of operations is fixed. Verification comes first, using the `x-zm-signature` and `x-zm-request-timestamp` headers, and a failed check returns 403. A 200 follows immediately on success, since the example notes that Zoom expects it within 3 seconds. Asynchronous processing of the event comes last.

Verification rests on an HMAC, a hash keyed with a secret. The handler forms the string `v0:${timestamp}:${JSON.stringify(body)}`, computes its HMAC-SHA256 digest in hex with the webhook secret token, and puts `v0=` in front. The result is compared with the signature from the header through `crypto.timingSafeEqual`.